**Q: I assume that if the router in a message bus system loses an event, something will crash and we'll notice. Is that true?**

A: It isn't. According to Anthropic's "Multi-agent coordination patterns" post of April 10, 2026, when the router misclassifies or drops an event, "the system fails silently, handling nothing but never crashing." The router is the component that delivers published messages to the agents subscribed to matching topics, so the post calls routing accuracy critical in the message bus pattern. An LLM-based router involves a trade-off: Anthropic says such routers provide semantic flexibility but introduce their own failure modes.